**Q: Claude Code stopped launching right after IT edited `allowedProviders`. Related?**

Very likely. In Claude Code managed settings (the policy an organization deploys to developers' machines), an `allowedProviders` value that is present but invalid is enforced as an empty allowlist until someone fixes it. With nothing on the list, every API provider is refused, and Claude Code doesn't start on that machine.

A smaller mistake has a smaller effect. If the value is readable and a single entry simply isn't a known provider name, Claude Code drops that entry, reports it, and enforces the remaining providers. Ask your administrator to correct the value in the managed source that sets the key.